After moving the model calls of a veterinary appointment assistant over to Microsoft Foundry, its developer tells colleagues that Anthropic has dropped out of the picture. The assistant runs on self-hosted Claude Managed Agents, and she is right about the connection but wrong about the processing.

The service that answers the server's model calls is called the inference provider. It is the Claude API by default, and another provider can be configured. A direct connection from the server to Anthropic exists only when the provider is the Claude API. With Microsoft Foundry selected, the server's connection goes to Microsoft Foundry, yet Anthropic still operates the model and processes the calls. An accurate note to her colleagues names Microsoft Foundry as the destination and Anthropic as the model's operator.